Better lighting for a retaken photo, or a switch to another government-issued photo ID, fixes most unsuccessful attempts to confirm identity with Anthropic. It also helps to inspect the ID for damage and confirm that it can be read clearly. Retrying is possible because the identity verification flow on Claude allows several attempts.